`instructions`, when supplied as a custom string for Claude API compaction, becomes the whole summarization prompt. Compaction is the server-side edit that summarizes a conversation and continues from the result, and it has a default prompt for that summary. The custom string is not appended to the default; it replaces it. Its author therefore has to write it so that the summary retains the task-critical state the default prompt would have kept.